**Where a repeated instruction goes once the history is summarized**

Directly under the summary looks like a natural spot for a reminder, but on `claude-fable-5-1` and other preserved-thinking models it invalidates all retained thinking below it, and a spot between retained turns does the same to the thinking that follows. The safe position is the end of the next Claude API request: compaction block, kept turns if there are any, your new `user` message, then the reminder. It stays there unchanged on later requests, with new turns added after it. The carrier, for an instruction, effort level or tool change after beta compaction (`compact-2026-09-04`), is a `role: "system"` message.